Teach For America is a leadership development organization. It serves people who want to co-create a more just world alongside young people in their communities. In the context of Claude Academy, Teach For America is the organization that partnered with Anthropic to produce the course AI Fluency for K-12 Educators.